**Knowing which subagent used a tool (Python Agent SDK)**

When a `PreToolUse`, `PostToolUse` or `PostToolUseFailure` hook fires inside a subagent, the Python Agent SDK includes that subagent's identifier and type in the input passed to the callback. The identifier is the string `agent_id` and the type is the string `agent_type`. They are optional keys of `PreToolUseHookInput`, `PostToolUseHookInput` and `PostToolUseFailureHookInput`, so a callback should test for them before reading.

```python
def log_subagent(hook_input):
    if "agent_id" in hook_input:
        print(hook_input["agent_id"], hook_input.get("agent_type"))
```